To trade grants for OAuth tokens and call a protected MCP server, a self-hosted Claude Managed Agents server using beta workload authorization grants needs the MCP server, the authorization server and the token endpoint allowed by host and port. Below, `login.example.com:443` serves both the issuer URL and the token endpoint. The settings file key that holds these entries is `mcp.allowed_hostnames`.

```yaml
mcp:
  allowed_hostnames:
    - mcp.example.com:443
    - login.example.com:443
```